**Settings review: a Gmail setup in Claude with a scheduled task**

Marco uses Claude's Gmail connector in ordinary conversations, in a scheduled task that labels email, and in Claude Duet. He wants to approve every change to his mailbox himself, and he asked a colleague to review his setup. These are her notes.

**Finding 1: the scheduled task was never checked.** Marco selects **Manual** under **Permission mode** in his message box, the setting that controls when Claude asks before acting, and he assumed this covered the task. Each scheduled task has an approval mode of its own. The task that uses Gmail should be set to **Manual** too.

**Finding 2: a standing approval is in place.** When Claude asked during an earlier run, Marco selected **Allow for all scheduled runs**. Later runs can therefore use that tool without asking. To undo it, he opens the scheduled task, sets it to **Manual**, and removes any approval shown under **Always allowed**.

**Finding 3: Chat conversations follow a different control.** Marco's message box shows **Chat** and **Cowork**, and he couldn't find **Permission mode** in a conversation he began in **Chat**. Such conversations don't have it. Claude follows the Gmail connector's **Tool permissions** there, which he can review by selecting **Gmail** at claude.ai/customize/connectors/yours. Tools that make changes should remain at **Needs approval**.

**Finding 4: Duet checks on its own schedule.** Marco believed that Claude looks at his email only when a request of his calls for it. That rule holds for the Gmail connector with one exception: Claude Duet checks connected apps every few hours.